**Release 3.0.0 image digests, listed by name and version**

Release 3.0.0 of the Claude Enterprise MCP tunnel stack, dated December 15, 2026, included two images, and each was listed with a `sha256` digest.

The proxy image `tunnel-gateway` `v1.0.0` had:

```text
sha256:c146ff0fe686494319ef97252d598165e0ae04f75ab0be15b1639bb4db176593
```

The tunnel client image `tunnel-client` `v0.4.9` had:

```text
sha256:c2c8d7e0b49f5cd892d76e9912d87a7c543d929425637d7d2fa7a57d1444f94b
```

The Helm chart of that release carried a separate digest.